# How to fix three Microsoft 365 connector problems yourself

This how-to is for members using the Microsoft 365 connector in Claude Desktop under Claude for Government. The connector lets Claude read your Outlook, OneDrive, SharePoint, and Teams content after you sign in with your Microsoft work account. The steps below are ones you carry out from your own computer.

## Turn the connector back on

When Claude tells you it can't reach Outlook, OneDrive, SharePoint, or Teams, you disconnected the connector or switched it off in a previous chat. Starting a fresh chat doesn't re-enable it.

1. Open **Plugins > Connectors**. On earlier versions of Claude Desktop the path is **Customize > Connectors**.
2. Select **Connect** if you see it.
3. Start a new chat, open the **+** menu, and turn on **Microsoft 365**.

## Get an accurate file count

A folder total from Claude can be off when the figure was estimated or taken from a search, since search results can include files stored outside the folder. Ask for an explicit listing of the OneDrive or SharePoint folder instead:

```
Open the Budget folder in my OneDrive and list every file
as a numbered list. Don't use search results.
```

## Make OneNote pages readable

Claude can find a OneNote file through the connector, but opening a notebook or reading its pages is not possible.

1. In OneNote, export the pages you need as a PDF.
2. Save the PDF to OneDrive or SharePoint.
3. Ask Claude to read the PDF from there.